A remote MCP server may mix tools that work for anyone with tools that depend on a user's account. Its developer can let people in Claude start on the first group immediately and postpone sign-in until Claude comes to a tool from the second group. The Claude connector feature that leaves certain tools open and asks for sign-in on the rest is called lazy authentication.